A teaching assistant in a university computer lab gets a complaint: Claude Code quits at launch on one workstation with `Unable to read managed policy settings.` The text says neither `Reading them timed out` nor `The read did not finish`, so retrying isn't the remedy.

The failure concerns managed settings, the policies the university deploys to Claude Code. One deployed source exists but couldn't be read, and no other admin source supplies a policy. The last line of the message points to the cause:

```text
Detail: <source>: <reason>
```

What happens next depends on who controls the machine. Its administrator either fixes the problem the `Detail:` line names, so the deployed source can be read, or removes that source. The teaching assistant doesn't administer the workstation, so her job is to send the message to the administrator.